**What the `file_exists` grader can see**

`file_exists` is a grader type in Claude Code's `claude plugin eval`. It passes when a file that Claude created matches its `path` glob, or, with `exists: false`, when none does. Only files created during the run count. A file that the scaffold created is invisible to it, and so is a file that Claude merely edited. For those files there are two alternatives: grade the contents with `{ source: file, path: <path> }` as a grader's `target` or `focus`, or use a `tool_used` grader on the `Edit` tool.